**Q: GitHub, Slack, Sentry, Grafana, Splunk, all wired into one Claude agent. What does that cost in context, and can I shrink it?**

A typical multiserver setup with those five can consume about 55k tokens in tool definitions before Claude does any work. The fix on Claude Platform is the tool search tool, available on Claude 4.5 and later models. It typically reduces the context spent on definitions by over 85 percent. The saving comes from on-demand loading: instead of holding every definition from all five servers up front, Claude searches the catalog and loads only the 3–5 tools a given request needs. Both numbers describe typical cases, so treat them as a guide to your own setup and not as a guarantee.